**Test plan: nine cases for a Claude Tag Update Bundle wrapper**

A wrapper around Update Bundle, the Claude Tag API request that changes a Bundle's `instructions`, should be tested against the cases below. The API is in beta and limited to Claude Enterprise organizations. Start every case from a Bundle whose stored instructions are `Answer briefly.`

| # | JSON body or text | Expected outcome |
| --- | --- | --- |
| 1 | `{"instructions": "  Cite tickets.\n"}` | Stored as sent, with both leading spaces and the final line feed |
| 2 | `{"instructions": ""}` | Cleared |
| 3 | `{"instructions": null}` | Cleared |
| 4 | No `instructions` field | Still `Answer briefly.` |
| 5 | 10,000 bytes of visible UTF-8 text | Accepted |
| 6 | 10,001 bytes of UTF-8 | `400` |
| 7 | `{"instructions": "   "}` | `400` |
| 8 | Text with tabs, line feeds, and carriage returns between words | Accepted |
| 9 | Text with a directional formatting character | `400` |

Case 3 needs a look at the body that actually goes out. Some clients drop a field whose value is `null`, which silently turns case 3 into case 4. Have the wrapper's clear operation send the empty string from case 2.

Build cases 5 and 6 from multi-byte text, because the limit counts bytes and a character count would miss the boundary.

Case 7 often surprises people who have worked with a Slack channel's or workspace's instructions, where text with no visible character clears the value. A Bundle rejects it.

Extend case 9 with control characters and runs of invisible characters, which also count as hidden. Cases 7 and 9 share one exception: when the text matches the stored instructions exactly, the API runs neither the visible-character check nor the hidden-character check.